**Under Enterprise Frontier Safeguards, which stored copy holds the model's reasoning, and can my team get at it?**

Model reasoning is part of Sealed Safety Data, along with prompts and responses, and your team can't read it. Sealed Safety Data is encrypted in Anthropic's format, so it stays unreadable to you even when it sits in a bucket that you own.

Enterprise Frontier Safeguards (EFS, in beta) has a second form for a workspace's prompts and responses, called a Transcript. A Transcript is a readable copy of a prompt and response, meant for your team to read. When someone at your organization needs to see what was asked and answered, the Transcript is the form to open.